**`/keybindings` in Claude Code**

`/keybindings` is the command to run to get started with customizable keyboard shortcuts, which Claude Code 2.1.18 added on January 23, 2026. The feature let users configure keybindings per context, create chord sequences and personalize their workflow. A chord sequence is a shortcut made of several key presses in order.

```
/keybindings
```